A stage manager named Orla keeps her pre-show tasks as plain lines and types "done" after each one she finishes. Claude Docs has a checklist block for this, with shortcuts for all three list types. On a Mac, Cmd+Shift+9 makes a checklist, Cmd+Shift+7 makes a numbered list for her cue order, and Cmd+Shift+8 makes a bulleted list for props. On Windows those are Ctrl+Shift+9, Ctrl+Shift+7, and Ctrl+Shift+8. When a task is complete, she presses Cmd+Return (Ctrl+Enter on Windows) on that checklist line to check the item. Pressing it again on a checked item unchecks it, which is useful when she resets the list for the next performance.